**Why some fields are absent from an MCP Inspector load-test summary**

A default MCP Inspector load test produces a summary without any mode-specific blocks, so code that parses it should not assume they exist. Running a scenario adds `steps`, and a stepped run adds `stages`. Turning on the matching flag or mode adds `intervals`, `warmup`, `openLoop`, `connections`, `churn`, `fanout` or `workers`. One more conditional block depends on how the run finished: if it ended short of its bounds, the summary explains this with a `reason` and a `detail` inside `stoppedEarly`.